With only a terminal open on a borrowed laptop, Wen, a freelance consultant, wants a one-off answer for a client: is the Compliance API switched on for the client's Claude API organization? Setting up a project and writing a program for a single lookup seems excessive.

A curl command to the beta Get Compliance Settings endpoint is enough. With the API key stored in the environment variable `ANTHROPIC_API_KEY`, Wen runs:

```bash
curl https://api.anthropic.com/v1/organizations/compliance_settings \
    -H 'anthropic-version: 2026-10-21' \
    -H "Authorization: Bearer $ANTHROPIC_API_KEY"
```

The key travels as a bearer token in the `Authorization` header, and `anthropic-version` carries `2026-10-21`. The path has no identifier because each organization has exactly one Compliance Settings resource. In the JSON reply, the `type` inside `state` reads `"enabled"` or `"disabled"`.